**Q: I'm about to copy my Claude Desktop app data to a new laptop. We're a third-party (3P) deployment, and my provider API key is saved in Setup. Will it carry over?**

Plan to enter it again. In 3P deployments, Claude Desktop v4.4212.0 (2026-10-29) changed provider API keys saved in Setup to be encrypted where the computer has secure storage. Keys saved earlier are encrypted at the next launch, so an older key is included. After a move of the app's data to another computer or another account, you enter the key again. The same goes for a rollback below version 4.29, because versions below 4.29 cannot read the encrypted keys.